# Troubleshooting Claude Code in a Locked-Down Docker Container

These entries apply to Claude Code or an Agent SDK application running in a hardened Docker container.

## DNS lookups and outbound connections fail

With `--network none`, this is the expected behavior: inside the container, a DNS lookup fails, and so does a direct connection to another host. To give code in the container a way out, run a proxy on the host and mount its Unix socket:

```bash
-v /var/run/proxy.sock:/var/run/proxy.sock:ro
```

You can set up that proxy to enforce a domain allowlist, inject credentials and log all traffic. Keep the allowlist limited to the domains the agent needs, because the agent can send data to any domain on it.

## The socket is mounted, but requests to a localhost proxy go nowhere

Check where `ANTHROPIC_BASE_URL` or `HTTP_PROXY` points. If either names a port on `localhost`, mounting the socket is only part of the setup. Relay that port, inside the container, to the mounted socket so that requests reach the host's proxy.

## The agent's shell commands start failing

Look for zombie processes. A hardened container limits processes and threads with `--pids-limit 600` as a guard against fork bombs. Zombies that are never reaped can exhaust that limit, which causes the agent's shell commands to fail. Add the option that reaps them:

```bash
--pids-limit 600 \
--init \
```

Memory has a separate cap: `--memory 2g` limits memory usage to prevent resource exhaustion.